**Splitting Slack usage by category, member and channel**

Usage of Claude in Slack, the product named Claude Tag, can be labeled with a spend category such as `dm`, a Slack user ID such as `U0123ABCDEF` (not a claude.ai ID) and a channel such as `C0123ABCDEF`. The fields are `claude_tag_category`, `claude_tag_user_id` and `slack_channel_id`, and each stays null until added to `group_by[]`. The user field does not combine with RBAC group grouping or filtering. They belong to Get Per-User Token Usage (`/v1/organizations/analytics/user_usage_report`), a legacy Claude API report for Claude Enterprise organizations with a `read:analytics` key. It omits Slack channel usage and covers direct messages only from members with a connected Claude account.